### Token-counting requests that stream-based cost tracking misses

A cost tracker that reads the TypeScript Agent SDK's message stream never sees the token-counting API requests that Claude Code sends to measure each category of a session's context, because they stay out of the stream. The Anthropic API doesn't bill for token counting. These requests come from `getContextUsage()` running in its `'full'` mode, which is what the method uses when no `detail` argument is given.

```typescript
// q is the Query object that query() returned
const usage = await q.getContextUsage(); // detail defaults to 'full'
```